**Can I stop the Claude Managed Agents tool runner from timing out during quiet periods? I figure I need some enormous millisecond value.**

No huge number is needed. In the TypeScript SDK, zero is the value that disables the idle timeout of the session tool runner, the beta helper that executes allowed custom tool calls and sends back their results:

```typescript
const runner = client.beta.sessions.events.toolRunner(session.id, { tools: [runTests], maxIdleMs: 0 });
```

In this call, `runTests` stands for a tool made with `betaZodTool`. Read `maxIdleMs: 0` as "no idle timeout", not "time out immediately". Since idleness will no longer end the runner, stop it from your own code: call `runner.abort()` once your event loop has followed the turn to its end.